**Q: I've built financial models for fifteen years, and my worry with AI tools is stale inputs and no record behind the work. How does Claude for Financial Services handle modeling?**

Financial modeling is among the common use cases for Claude for Financial Services, and it covers both of your concerns. It generates and updates models with real-time data, and it maintains full audit trails while doing so. That applies to creating a new model as well as refreshing an existing one. Claude connects directly to financial data providers through Model Context Protocol (MCP) connectors, which require valid licenses for those providers. The product is built for research and analysis, not investment advice.